"Fable" and "fable 5.2" are two ways of naming Claude Fable 5.2, whose Claude API model ID is `claude-fable-5-2`. The model is active, with a 1M context window and 128K max output. It is also the choice for requests that name no family at all and ask only for the "most powerful" or "most capable model."